A property management company has Claude fill in maintenance tickets on contractors' web forms. The proof of concept ran on Claude Mythos 5.1 over the Claude API, and procurement has now chosen Claude Platform on AWS. The developer has to confirm the model before migrating her Python code.

Her agent is built on the browser toolset, one of the browser and computer use SDK toolsets. These Python and TypeScript classes let Claude work a browser or desktop supplied by the developer. On Claude Platform on AWS they are in beta through the Messages API for Claude Fable 5.2, Fable 5.1, Fable 5, Opus 5.6, Opus 5.5, Opus 5, Opus 4.8, Sonnet 5.6, Sonnet 5.5, Sonnet 5, and Haiku 5.5.

That list contains no Claude Mythos model of any version. She switches to a listed Fable, Opus, Sonnet, or Haiku model, such as Claude Opus 5.6, which this platform supports.